`anthropic_beta_external_storage`, the Anthropic Terraform provider's name for a bucket in an organization's own cloud account, cannot be deleted while it is in use, because the Anthropic API refuses the delete. In that case a Terraform destroy fails with the API's message, and so does any change that replaces the storage. Terraform keeps the storage in its state after the failure.